**When a sandbox startup failure can fail the request on Bedrock**

Whether sending events can fail because of the sandbox depends on how a Managed Agents session on Amazon Bedrock is set up. With neither an S3 resource nor an S3 skills folder, the call may wait for the sandbox and then fail should it not start. That differs from a session with an `s3_mount` or `s3_object` resource, where the call succeeds without waiting. The beta endpoint in both cases is Send Events.